Additional `.md` files in a custom Claude skill organize documentation beyond the required `SKILL.md`, and the top-level folder can hold any number of them. The Claude Cookbook notebook published October 15, 2025 stated that all `.md` files in the root directory are available to Claude when the skill is loaded, not just `SKILL.md` and `REFERENCE.md`.

```
skill_name/
    SKILL.md             # main instructions (required)
    REFERENCE.md         # API reference (optional)
    EXAMPLES.md          # usage examples (optional)
    TROUBLESHOOTING.md   # common issues (optional)
    CHANGELOG.md         # version history (optional)
```